**Attaching on Claude Platform on AWS is where key problems show**

Claude Platform on AWS lacks the **Verify** step, so a problem with a customer-managed encryption key (CMEK) becomes visible when you attach the key. One cause is a key policy mismatch. To look for it, print the policy:

```bash
aws kms get-key-policy \
  --region <REGION> \
  --key-id <KEY_ARN> \
  --policy-name default
```

Then compare the output with the policy on the setup page.